**"Sign in to Claude Console" button on a different device**

The "Sign in to Claude Console" button appears in the Claude Console login email. If you click it on a device other than the one that requested the email, it generates a verification code. A typical case is requesting the email from a web browser and then opening it on a phone. To authenticate, enter the code on the original device where you requested the login email.